**Channels shared within one Claude organization**

When all the Slack workspaces sharing a channel belong to one Claude organization (the account a company sets up for Claude), Claude Tag replies there, provided an admin hasn't turned it off for these channels. It works with only the organization's default access and settings. Repositories, instructions, and memory set up for that channel or its workspaces don't apply, and from time to time Claude posts a notice in the thread explaining this. Where guest access is restricted, the guest check, which keeps Claude off in channels with guests, applies first.